For at most 1 hour after last use, the Claude Messages API can hold a conversation with its system prompt and tools so that later turns send only new messages. The data lives in memory only, never reaches durable storage, and is encrypted with a key that the server manages. The beta feature behind this, message threads, falls outside zero data retention (ZDR) eligibility, though adopting it leaves your use of other ZDR-eligible features unaffected.